**Test plan: a streaming desktop agent built on the Claude API**

*Scope.* The agent operates a desktop through the Computer Use toolset `computer_toolset_20260801`, shows tool inputs on screen while they are produced, and uses Compaction during long runs.

*Group A: several calls in one response.* Parallel Tool Use is the case in which one response holds more than one tool call.
- A1. Give the handler a response with three tool calls and confirm that it follows the feature's execution semantics.
- A2. Check the returned results against the result-formatting rules, since those rules keep parallel calls working.
- A3. Disable parallel tool use, which the API allows, and confirm that the agent still finishes the scenario.

*Group B: streamed inputs.* Fine-grained Tool Streaming delivers a tool's input as it is written.
- B1. Cut a stream in the middle of an input and confirm that partial JSON does not crash the display.
- B2. Supply invalid JSON and confirm that the handler deals with it deliberately.

*Group C: the toolset.*
- C1. Assert that results carry `toolset_name`.
- C2. Review the toolset's configs and member tools against the intended setup.
- C3. Exercise batch actions in a test of their own.

*Group D: Compaction.*
- D1. List the ways in which Compaction can be triggered, as there is more than one, and test each that the agent relies on.
- D2. Confirm that the trigger config matches the design.
- D3. Confirm that the chosen model is among the supported models and that the beta headers are sent.
- D4. Run Compaction together with streaming, a combination that the API offers and that this agent depends on.

*Exit criterion.* All four groups pass on the model and configuration intended for release.